A hard-coded list of model IDs can't cover models that come out after it was written. An application that decides at run time whether to declare the `wait` tool and send running results (`tool_result` blocks with `status: "running"`) can ask the Claude API first. This matters because an unsupported older model answers such a request with a 400 error. The lookup goes to the Models API, and the answer for async tools is in the model's `capabilities.async_tools.supported` value.